**Retrospective: too many copies of one agent**

*What happened.* A nightly job built on Claude Managed Agents (beta) called the create method at the top of every run and then started a session with the result. After a month, the team had dozens of separate agents with identical settings, and nobody could say which run had used which one.

*Why it happened.* The author treated the configuration as something each session has to supply again. An agent is a reusable, versioned resource that defines persona and capabilities. It is meant to be created once, and each later session start refers to it by ID, a value like `agent_01HqR2k7vXbZ9mNpL3wYcT8f`.

*How it was spotted.* Every create response showed a new `id` and `"version": 1`. A new agent begins at version 1, and the number goes up only when an update changes that agent. The response also carries `"type": "agent"` and the timestamps `created_at`, `updated_at` and `archived_at`, the last of which is `null` in Anthropic's documented example.

*The fix.* Creation moved into a one-time setup script using the Python SDK, where `client` is an already configured SDK client:

```python
agent = client.beta.agents.create(
    name="Coding Assistant",
    model="claude-opus-5-6",
    system="You are a helpful coding agent.",
    description="Handles nightly maintenance of the build scripts.",
    metadata={"owner": "build-team"},
    tools=[
        {"type": "agent_toolset_20260401"},
    ],
)
```

The nightly job now stores the returned ID and reuses it. A setup step with curl or the `ant` CLI would have served as well as the SDK.

*Labeling.* Three fields now help people identify the agent. The required `name` is a label for humans, `description` states what the agent does, and `metadata` holds arbitrary key-value pairs for the team's own tracking, here the owning team.